`test-audit` is a component of the Scapegoat plugin for Claude that audits tests that already exist. It can work on a diff, a file or a whole suite. According to the plugin's marketplace listing, each test receives one of four verdicts (keep, merge, rewrite or delete) together with the reason, so that a suite loses its noise.